The `comments` skill of the regulatory-legal plugin in Anthropic's claude-for-legal repository loads its context from two files. The first holds all tracked NPRMs (notices of proposed rulemaking) along with their status. The second supplies the default comment decision owner.

```
~/.claude/plugins/config/claude-for-legal/regulatory-legal/comment-tracker.yaml
~/.claude/plugins/config/claude-for-legal/regulatory-legal/CLAUDE.md
```

Both files sit in the same `regulatory-legal` configuration folder, with the tracker stored as `comment-tracker.yaml` and the owner setting kept in `CLAUDE.md`.